**An unconnected GitHub Enterprise account blocks a marketplace add**

Adding a Claude Code plugin marketplace (a catalog of plugins) hosted on GitHub Enterprise Server from claude.ai depends on your personal GitHub Enterprise account being connected. The connection in question is yours, as opposed to an organization policy that an admin manages. When that account hasn't been connected yet, the add from claude.ai fails with a GitHub access error.